**We added a second Docker Compose install to an MCP tunnel we already run in Claude Enterprise. A tool call in claude.ai succeeded. Can I sign off on the new install?**

Only if the new install's own log shows the request. For another install of an existing tunnel, keep repeating the test, in which a member asks Claude to use one of the connector's tools, until this install's `mcp-proxy` log records a success. `mcp-proxy` is the tunnel stack's proxy. Check it on the new install within 2 minutes of each call:

```bash
docker compose logs --since 2m mcp-proxy | grep "request completed"
```

You're finished when a `request completed` line for the call appears there with status `200` or `202`.